An investor studying a biotech may want a written assessment, a model to adjust, a way to flip between scenarios, and a view of when patents expire. All four can come from one due-diligence request to Claude, which in a worked example with Claude Opus 5.5 returned a research memo, a downloadable financial model, an interactive scenario dashboard and a patent cliff timeline. Every projection in them depends on the supplied documents and assumptions, and real outcomes may differ. A qualified financial professional should be consulted before investing, because Claude serves as a research tool rather than an advisor.